**A lone `requested` line and a failed turn**

A `requested` line for the `cli_api_auto_mode_server_check` event in Claude Desktop's diagnostic report means that the session asked the model provider behind the LLM gateway to review Claude's Auto mode actions. The lines after it are normally the result. If no result line follows and the turn failed with an error, the request that asked the provider for the review got an error. The line appears in `cli-diagnostics-log.txt` inside the exported `.zip` file, and the report covers streamed responses only.